**`"oversized_image": "error"` with URL and file ID images**

`"oversized_image": "error"` in an image block's `transformations` field rejects images that the Claude Messages API would resize, and it covers images supplied by URL or file ID too. Those are checked once their bytes have been fetched. Their rejection carries the usual message minus the leading position, so it does not tell you which image failed. Only embedded base64 images are identified by position, such as `messages.0.content.0`.